**Decision guide: Claude Platform on AWS or Amazon Bedrock (`bedrock-mantle`)?**

Both offerings put Claude behind an AWS account, so the choice turns on who operates the service and who processes the data.

*Must AWS be the sole data processor?* If so, pick Claude in Amazon Bedrock (`bedrock-mantle`), which AWS operates and which exposes the Messages API at `/anthropic/v1/messages`. Claude Platform on AWS does not meet that requirement. There Anthropic runs the stack and acts as data processor for inference inputs and outputs, while AWS handles billing and identity metadata.

*Is early feature access the priority?* When Anthropic as processor is acceptable, Claude Platform on AWS typically receives features on the same day as the Claude API, subject to some feature limitations. Bedrock follows its own release schedule.

*How will the bill arrive?* AWS is the invoicing party either way, but the channel differs. A Claude Platform on AWS subscription and its billing are handled in AWS Marketplace, whereas Bedrock is billed as a native AWS service. Prices on Claude Platform on AWS are expressed as Claude Consumption Unit rates, so a cost estimate should be built from those rates. Negotiated discounts and Marketplace private offers do not move automatically from one offering to the other, and an Anthropic account representative sets up commercial terms for Claude Platform on AWS.

*Where will the team watch spending?* Claude Platform on AWS customers get the Claude Console at platform.claude.com, which displays usage, cost, and workspaces. The way in is a sign-in through the AWS Console.